Past chat citations appear when Claude refers to your earlier conversations through chat search, the feature on paid plans (Pro, Max, Ultra, Team and Enterprise) that lets Claude look through previous chats when you ask. Each citation links back to the original chat, so you can see where the information came from. Alongside the citations, Claude offers the option to delete specific conversations.